An endpoint engineer named Ingrid has a working list of remote servers in her Linux setup for Claude Desktop. She now has to deliver the same list through a configuration profile, a registry policy, and a bootstrap server, and she wonders whether she can paste it unchanged.

The list is the `sshConfigs` array, which puts named SSH connections in the Claude Desktop environment picker, and its form changes with the delivery method. In a `.mobileconfig` or a registry policy, she writes the array as a JSON string. In a bootstrap response, the key goes inside the `codeSurface` object:

```json
{
  "codeSurface": {
    "sshConfigs": [
      {
        "id": "build01",
        "name": "Build server",
        "sshHost": "build01.dev.example.com"
      }
    ]
  }
}
```

In a bootstrap response, `sshConfigs` is also one of the keys that require user consent.